# Worked example: handing over a running Agent Proxy

An engineer has finished setting up the self-hosted Agent Proxy, which is in public beta, on a Linux VM for a Claude Code self-hosted environment. The runners have the proxy's address and trust its certificate authorities (CAs). She now writes a handover note that splits the ongoing work among three colleagues.

**To the colleague on call for the proxy.** This person owns updates and troubleshooting for the running proxy, a job with six parts: new versions, the Agent Proxy key, the serving CA, rollbacks, health checks and error messages. She includes one error message that appears when a session doesn't start because the proxy is stopped, and the command that finds it on a runner's VM:

```bash
sudo journalctl -u claude-runner --since '5 minutes ago' | grep 'the self-hosted agent proxy at'
```

She adds two cautions. A proxy outage can interrupt running sessions. Also, the check that sessions don't start without the proxy is skipped on runners that set `SELF_HOSTED_RUNNER_SKIP_AGENT_PROXY_CHECK=1`.

**To the colleague who manages secrets.** This person owns the Agent Proxy's credentials. The note lists secret references, the secrets file and cloud secret managers, followed by the proxy's own identities in AWS and Google Cloud. It also records that the Agent Proxy key belongs only where the proxy reads it.

**To the colleague who runs the runner fleet.** This person owns moving the self-hosted environment itself to production, which covers the fleet's hardening, its egress and git. As a starting point, the note describes the finished setup state: each runner runs as a non-root user and reaches only what the runner egress rule allows.